**Verifying Claude's identity token on each request in Claude Tag**

Some organizations want their own service to check Claude's identity token each time a request arrives, instead of exchanging it at an OAuth 2.0 token endpoint for an access token. The identity token is short-lived and names the organization and the agent making the request, which is Claude's identity in one Slack channel. In Claude Tag federated agent access, the choice for this design is to connect a gateway rather than an authorization server.